**Q: If I take Anthropic's course on the Claude API, are there tests along the way, and do I get anything for finishing?**

Yes to both. "Building with the Claude API" is a course on Claude Academy, and it includes eight quizzes. Most of the course's modules close with a quiz on what they taught, such as the quiz on accessing Claude with the API, the quiz on prompt evaluation, the quiz on tool use with Claude and the quiz on Model Context Protocol. After the last teaching module, which covers agents and workflows, the course ends with a final assessment. A completion badge comes after that final assessment.